Kenta Yamamoto of primeNumber spent 30 days going all in on Claude Code sub-agents. By his account, what came out of that period was that the agent itself was not the real unlock. The data layer feeding the agent was. This finding is part of the description of his Code with Claude session, "Code less, query more with sub-agents and data".